Impact metrics are the category of Claude Enterprise success metrics that sits beside activity metrics. Anthropic suggests three of them for a deployment:

- Time Saved per User per Week: a target of 3+ hours, measured by user survey.
- User Satisfaction Score: a target of 4.0+ out of 5.0, measured by quarterly survey.
- Tasks Augmented by Claude: a target of 5+ per week, measured by user self-report.

All three come from users themselves, through surveys or self-reporting, rather than from the Admin Dashboard.